**App A's customer, app B's service account**

A customer links through app A, but your request to bill them authenticates as app B's operator service account, and they never linked through B. The Claude API refuses it without saying why, as it would if the request named a user profile other than the linked one. In Claude Platform OAuth linked billing (beta), relinking doesn't help here. Name the linked profile, and use app A's operator service account or that connection's access token. The refusal you'd see is 403 `user_profile_billing_not_authorized`.